**The `status` field of an `APIKey` object**

In the Claude API, `status` is the field of an `APIKey` object that reports the state of an API key. It takes one of four string values: `"active"`, `"archived"`, `"expired"` or `"inactive"`. A key that has been turned off with the Disable API Key endpoint, `POST /v1/organizations/api_keys/{api_key_id}/disable`, carries the value `"inactive"`.